**Q: I'm running Claude Code on Alpine Linux and `@file` mentions find nothing. Someone told me to install ripgrep, but all the guides I see use apt. What's the Alpine way, and which repository has it?**

Alpine installs it with `apk`:

```bash
apk add ripgrep
```

The `ripgrep` package lives in Alpine's community repository.

The advice you got fits the symptom. Claude Code bundles a `ripgrep` binary that may not run on every system, and missing results from the Search tool or `@file` mentions point to that. Once the Alpine package is installed, set `USE_BUILTIN_RIPGREP` to `0` in your shell environment or in the `env` block of `settings.json` so Claude Code uses it.